Estimating what one consultation adds to an agent's bill starts with its usual output size: 1,400 to 1,800 tokens in total, of which the text portion is typically 400 to 700 and thinking accounts for the rest. The higher-intelligence model stops there. It never writes the complete deliverable, such as the code for a worker pool in Go. The lower-rate executor model produces that after reading the guidance. This split of a short plan from a long answer is how the advisor tool, in beta on the Claude API, saves money.